**Q: I'm an Owner, and flipping on "Chat and Cowork unified" opened a list of roles. Can I just confirm it?**

Review it first if any members should stay on Cowork (local mode), where tasks run on their own computers in Claude Desktop. The list that opens when you turn on the **Chat and Cowork unified** toggle selects the custom roles that can have it. Clear the roles that belong to your local-mode members, and then confirm.

Those members need their role set to **Custom**, and every custom role they hold must include Cowork and leave out **Chat and Cowork unified**. Otherwise, once unified Claude is on for them, tasks they start in a conversation run in the cloud. Before you turn it on, also ask members to copy needed work out of their local task folders, because cleanup on their computers continues.